# Timeline: the fictional INC-2047 thread in Anthropic's On-Call Kit

The GitHub repository anthropics/oncall-kit contains a short incident thread at `test-fixtures/corpus/threads/INC-2047.md`. Its heading reads "INC-2047 — 2026-06-27 (FICTIONAL — test fixture)", so the incident, the people and the times are all made up. The repository holds the On-Call Kit, a reference implementation for putting Claude in a team's incident channel. The kit is not maintained and does not accept contributions.

In the invented thread, events run in this order:

1. **Report, 2026-06-27 at 08:45.** Sam Wu tags `@ci-oncall`, the on-call for continuous integration (CI), and writes: "docs build is red on main since this morning. no alert fired that I can see." The problem therefore reaches the on-call through a person, and the reporter has seen no alert for it.
2. **Acknowledgment, same date.** Kai Chen takes the incident with the words "on it."
3. **First look.** After poking around, Kai says that "this one didn't match our usual patterns."
4. **Root cause.** Kai posts "docs build broken by markdown lint version."
5. **Fix.** The remedy is given in two words: "pinned linter."
6. **Resolution, marked `[+22m]`.** Kai reports that metrics are back to baseline and resolves the incident.
7. **Note for next time.** The closing message reads "note for next time: dev report".

Only two people speak in the thread, and every message after the opening report comes from Kai Chen. Claude does not appear in it. The file carries a 2026 Anthropic PBC copyright line and the license identifier `Apache-2.0`.